**`fastMode` and `fastModePerSessionOptIn`**

`fastMode` is a Claude Code setting that turns fast mode on for sessions where fast mode is available. `fastModePerSessionOptIn` requires developers to turn fast mode on each session. The two keys share the scope `Any file`, which means user, project, local, and managed settings can all hold them.